**I'm new to our identity stack. What is Idira SWA, and what does it actually hand my service?**

Secure Workload Access (SWA) is how Secrets Manager from Idira implements the SPIFFE workload identity standard. If the name Idira is unfamiliar, the company was formerly called CyberArk.

Your service gets two things from SWA. The first is a SPIFFE ID, which names the workload. The second is a JWT-SVID, where SVID stands for SPIFFE Verifiable Identity Document. The JWT-SVID is a JSON Web Token with a short lifetime, and the SPIFFE ID travels inside it. When an SWA workload authenticates to the Claude API through Workload Identity Federation, the JWT-SVID is the credential that it trades for an Anthropic access token.